# Questions about Claude Tag credential hosts and what needs claude.ai

The Claude Tag API (beta, Claude Enterprise organizations only) manages Bundles, which hold credentials and domain entries. A domain entry allows or blocks requests to hosts.

**My Bundle blocks nothing, so why does my credential request return `credential_host_restricted`?**
The blocking entry can belong to any Bundle, even one attached elsewhere. This `400` error refers to it as a network rule that blocks, or holds for approval, requests to a credential host or the token endpoint. A block on only some methods or paths is enough.

**How do I lift the block for a host I need?**
List the Bundles, read their domain entries, and look for a block entry matching the host. Approval-required entries appear as block entries. Provided the change is safe everywhere that Bundle applies, rewrite the entry with only the hosts that must stay blocked. A wildcard that covers your host has to be replaced. Delete the entry if no hosts remain, and use claude.ai if the API refuses.

**What if no listed Bundle has the entry?**
Bundles that Claude Tag manages are absent from the API's list. Check claude.ai, and then ask your Anthropic account team if the entry isn't there.

**Is `credential_host_in_use` the same problem?**
No. That `409` error points to a read-only credential in the Bundle that covers one of your `allowed_hosts`, and `error.details.credential_id` identifies it. Either drop the host from your request or remove it from that credential in claude.ai.

**Can I edit the read-only credential through the API instead?**
Updating or deleting it returns `credential_read_only` with status `400`. It is changed in claude.ai.